**Cheaper or faster Claude API code: the Claude Code workflows for each**

If people wait too long on an app that calls the Claude API, Claude Code can locate where the time is spent and suggest changes that shorten the wait; type `/claude-api latency-optimize`, available from v2.1.319. If the concern is spend, Claude Code can profile it and suggest savings individually, considering things like model choice, effort, batch processing, prompt caching and cutting input and output tokens that aren't needed; type `/claude-api cost-optimize`, available from v2.1.247. The bundled `/claude-api` skill provides both.